**Q: I locked down network egress for Claude Cowork, so web search is blocked too, correct?**

No, the two are controlled separately. Network egress determines what Claude Cowork can reach when it runs code, and your network and data policies should drive that choice. It doesn't govern web search.

Web search lets Claude search the web in both Chat and Claude Cowork. Owners switch it on or off in Organization settings > Capabilities, which is where to go if you want it disabled. When it is on, users on a custom role additionally need a role that grants web search, so check their role if some of them lack it.